**Q: I've got a folder of assorted prompts I like. Should I just expose all of them from my MCP server?**

Be selective. Prompts on a Model Context Protocol (MCP) server, which are sets of user and assistant messages that clients can request, should meet three standards: high quality, well tested, and relevant to the purpose of that server. A server that works with documents is a natural home for a "format" prompt that takes a document ID; prompts unrelated to what the server does fail the relevance test. Testing comes early, too: the first step of the MCP prompt workflow is to write and evaluate the prompt, and only after that do you define it in the server.